**Q: How is Notion using Claude Managed Agents? Is it just for their engineers?**

It serves more than engineers. According to Anthropic's Claude Managed Agents announcement of April 8, 2026, Notion lets teams delegate work to Claude directly inside their workspace. Engineers use it to ship code, while knowledge workers use it to produce websites and presentations. Anthropic says dozens of tasks can run in parallel while the whole team collaborates on the output. At the time of the announcement, the capability was available in private alpha inside Notion Custom Agents.